A lighting retailer's support bot looks up product sheets, hands the matches to Claude as `search_result` blocks, and gets back JSON that fits a schema. The developer then wants each answer to point at the passage behind it, switches that option on for the search results, and every call fails with status 400.

The cause is a rule of the Claude API: citations and structured outputs can't share a request. When citations are enabled on any user-provided document, whether a `document` block or a `search_result` block, and the request also contains `output_config.format`, the API responds with a 400 error. Older code that sends the deprecated `output_format` parameter is rejected in the same way.

One of the two has to go. The developer can keep the schema and disable citations, or remove the format parameter and keep citations.